An HR help desk bot answers questions from the employee handbook. Staff keep asking where an answer came from, so the developer added a prompt line begging Claude to quote the passage, plus string matching to find that quote again in the handbook.

Citations on the Claude API replace that workaround. A citation is structured data on a response text block that gives the cited text and its location in a supplied document. In the Anthropic C# SDK the switch is per document: each `DocumentBlockParam` that should be citable sets `Citations = new CitationsConfigParam { Enabled = true }`.

```csharp
new DocumentBlockParam
{
    Source = new PlainTextSource("New hires receive a laptop on their first day."),
    Title = "Employee Handbook",
    Citations = new CitationsConfigParam { Enabled = true },
}
```

The setting belongs to the document block itself, so the bot sets it while building the message content. It then reads the results from `TextBlock.Citations` in the response.